The cold-start-interview skill of the commercial-legal plugin (anthropics/claude-for-legal) includes referral advice for non-lawyers without regular attorney access. It recommends contacting the professional regulator: the state bar in the US, the SRA/Bar Standards Board in England & Wales, the Law Society in Scotland, Northern Ireland, Ireland, Canada or Australia, or the local equivalent. According to the skill, most offer a lawyer referral service as the fastest starting point, and many offer free or low-cost initial consultations. Small businesses are also pointed to local law school clinics and equivalents like SCORE mentors in the US, and individuals to legal aid organizations.